`mcp_servers` is the argument of `client.beta.agents.create` in the Python SDK that declares an MCP server on a Claude Managed Agents agent. For GitHub, the entry has type `url`, the name `github` and the address `https://api.githubcopilot.com/mcp/`. A companion `mcp_toolset` entry goes in `tools`, and its `mcp_server_name` repeats the server's `name`.

```python
agent = client.beta.agents.create(
    name="GitHub Agent",
    model="claude-opus-5-6",
    mcp_servers=[{
        "type": "url",
        "name": "github",
        "url": "https://api.githubcopilot.com/mcp/",
    }],
    tools=[{"type": "mcp_toolset", "mcp_server_name": "github"}],
)
```